Send mode is the part of the ip-legal takedown skill in Anthropic's claude-for-legal repository that drafts a DMCA §512(c)(3) takedown notice. It is started with a flag:

```
/ip-legal:takedown --send
```

The mode opens with four steps in a fixed order. Step 1 identifies the copyrighted work. Step 2 identifies the infringing material and its location. Step 3 is the fair-use gate, and Step 4 establishes the sender's good-faith belief that the use is not authorized.